**Briefing: Anthropic's On-Demand Webinar with Zingage**

**Title and format.** "From 0 to 1: How Zingage Built AI-Powered Home Care on Claude" is an Anthropic webinar offered on demand.

**Speakers.** Victor Hunt, Co-Founder and CEO at Zingage, is featured along with two people from Anthropic: Araba Koomson, Account Executive, and William Hu, Applied AI.

**Subject.** Zingage put Claude, Anthropic's AI model, to work as the operational backbone for home care across 400+ agencies. In that deployment Claude automates scheduling, intake, billing, compliance, and crisis management.

**Stated learning topics.** The webinar page lists three:

- *From prototype to production in regulated healthcare.* Hunt describes how Zingage architected and deployed Claude. The account includes the things that worked, the things that didn't, and the way the team built trust in a high-stakes care delivery context.
- *Live workflow demonstrations.* Viewers see Claude automating the five home care workflows in real time.
- *Scaling agentic AI in HCLS.* Under this heading the session gives practical lessons for founders and operators who are building on Claude in healthcare.

**Questions and answers.** The third topic includes Q&A from both sides of the deployment, Zingage and Anthropic's Applied AI team.